`response.content` in the Anthropic Python SDK lists the blocks of a Messages API reply, including interleaved thinking, which is reasoning between tool calls. This request sends a question, a `tool_use` block, and a `tool_result` with the matching ID, then prints each block by type.

```python
client = anthropic.Anthropic()
tool_use_id = "toolu_01D7FLrfh4GYq7yT1ULFeyMV"

response = client.messages.create(
    model="claude-opus-5-6",
    max_tokens=16000,
    thinking={"type": "adaptive", "display": "summarized"},
    tools=[{
        "name": "get_record",
        "description": "Get a product or supplier record by ID.",
        "input_schema": {
            "type": "object",
            "properties": {"id": {"type": "string"}},
            "required": ["id"],
        },
    }],
    messages=[
        {"role": "user", "content": "Will product MUG-7 sell out before a reorder lands?"},
        {"role": "assistant", "content": [{
            "type": "tool_use", "id": tool_use_id,
            "name": "get_record", "input": {"id": "MUG-7"},
        }]},
        {"role": "user", "content": [{
            "type": "tool_result", "tool_use_id": tool_use_id,
            "content": "stock: 140, sales by week: 20, 35, 61",
        }]},
    ],
)

for block in response.content:
    match block.type:
        case "thinking" if block.thinking:
            print(f"Thinking: {block.thinking}")
        case "tool_use":
            print(f"Tool call: {block.name}")
        case "text":
            print(block.text)
```